**I'm new to Managed Agents workflows. If one of the workflow's threads calls my custom tool, do I have to open a stream for that thread to see it?**

You don't. In Claude Managed Agents (beta), tool calls from the threads of a dynamic workflow run appear on the primary thread's stream, which is the session-level event stream you already read. This covers a custom tool call, a tool confirmation, and a sandbox tool call on a self-hosted sandbox.

The event's `session_thread_id` names the run thread that made the call, so you can tell where it came from. Your answer doesn't need it: reply with the `tool_use_id` or `custom_tool_use_id` alone.